A startup's only engineer is designing a dashboard that should update when things happen in Zoom. His first idea is to ask Zoom every minute whether anything has changed, and he would like a second opinion.

That repeated asking is polling. For Zoom webhook questions, the rest-api skill of the Zoom plugin (partner-built, in Anthropic's knowledge-work-plugins repository) recommends an event-driven architecture over polling. In such a design, the dashboard reacts to webhook events as they arrive.

The skill also tells Claude to show the signature/verification steps and the typical pitfalls when answering these questions. Verification, by CRC or event verification, is one of the common forum asks about webhooks that the skill lists. Following this pattern, the engineer would build the dashboard around webhooks and include the signature/verification steps in the design.